**Finishing a charity's campaign at your own expense**

A food bank can no longer pay for Claude usage in a donor-letter writing tool, three weeks before its appeal ends. The founder wants to stop charging the charity and still let it finish its letters, but fears that disconnecting erases the account record.

It won't. In Linked billing, part of Claude Platform OAuth (a beta service), each customer has a user profile in the developer's organization. Unlinking ends the connection to the customer's Claude organization and marks the profile **Unlinked**; the profile is not deleted.

The tool can go on serving the food bank by sending its requests with `bill_to: "self"`. The founder's organization then pays for them. Requests that still try to bill the food bank get `403 user_profile_billing_not_authorized`, or possibly `401 authentication_error` when sent with the customer's access token.